# The agent as credential holder in Claude Tag

Claude Tag lets Claude work in a team's tools from Slack. It does so through connectors, and a Claude Tag connector authenticates the agent, not a person. The credential belongs to Claude's agent identity rather than to the admin who entered it.

This explains what the **Add a connector** dialog contains. It lists services for which Claude can hold a credential of its own. Connectors that the organization or its members have set up on claude.ai are a separate matter, and one on a member's personal claude.ai account never shows in the dialog. Personal connectors continue to work in DMs.

Google services follow the same model. An admin supplies a service-account key or signs in with an account made for Claude. Either way, the agent ends up with a single credential that can reach the data the channel needs.

Once a connector exists, it is managed on its own page, which someone with the **Owner** role or the **Claude Tag Admin** permission opens from **Organization settings > Claude Tag** by selecting the **Claude's connectors** tab under **Claude's access** and then the connector. The page answers two questions:

* **Where can Claude use this connector?** **Assign access** lists the places.
* **Which credentials does Claude hold for the service?** The **Access from** table lists each one.

The default answer to the first question is broad. When a connector is added from the **Claude's connectors** tab, its first credential is placed on the **Slack** row under **Assign access**, in the **Access** column. That row stands for all of Slack, so every workspace and channel has the credential until an admin restricts it.